**I'm new to this report and saw a note starting with "Aggregated" on an ETH row. When does the TRES validation skill combine balances from different chains?**

Rarely. The tres-asset-balance-validation skill, part of the TRES Finance plugin for Claude Code, normally compares native tokens chain by chain. It aggregates TRES balances across chains only as a fallback, when DeBank returns fewer entries than TRES does for the same symbol. The skill says this can happen if DeBank merges certain bridged token balances. When it does aggregate, it adds a note showing what was combined, such as `"Aggregated: ETH (eth) + ETH (arb)"`, which is the kind of note on your row.